An industry analyst drafting a note on AI in sales tools wants to separate launch-week curiosity from lasting use. She asks when Clay, the platform for revenue operations and growth teams, began offering Claude and what happened to usage afterward. Anthropic's case study on Clay dates the addition of Claude to April. It reports that adoption among Clay users started high and had steadily increased since then. The strong start followed demand that built up beforehand: Yash Tekriwal, Clay's Head of Education, said hundreds of customers had asked when the models would be added. In her note she attributes both the timing and the trend to the case study.